**Exactly 256 MCP tools plus the built-in toolset**

*Funny coincidence: our MCP server exposes precisely 256 tools, and I heard 256 is the limit. I also want the built-in toolset. Do I just squeak in?*

You're one over. In Claude Managed Agents (beta), the 256 cap applies to entries in the agent's `tools` array. Each MCP tool that you wrap as a custom tool, meaning a `custom` entry that your self-hosted sandbox worker executes, takes one entry. The built-in toolset, `agent_toolset_20260401`, takes one more. Your plan comes to 256 + 1 = 257 entries.

With the built-in toolset present, 255 wrapped tools is the maximum. Drop at least one, and ideally declare only those tools that you intend the agent to use.